# How to run your first task in Claude Code agent view

Agent view is the Claude Code screen that lists background sessions, which are full conversations that run without a terminal attached. It is in research preview, so the keys below may change.

**1. Open it.** Run this from your shell:

```bash
claude agents
```

In a directory where you have not yet accepted the workspace trust dialog, that dialog appears first. It is the same one that plain `claude` shows. Accepting saves trust for the workspace and continues, and declining exits Claude Code without opening agent view.

**2. Dispatch a task.** Describe the task in the input at the bottom and press `Enter`. A background session starts, and its row shows whether it is working, waiting on you, or done. The session runs on the model named in the agent view header. Its starting permission mode depends on how you opened agent view.

**3. Peek.** Move to the row with the arrow keys and press `Space`. The peek panel displays the latest output, or the pending question, instead of the whole transcript. To answer, type your reply and press `Enter`; you stay in agent view.

**4. Attach.** For the full conversation, press `Enter` or `→` on the row. The session takes over the terminal as a full interactive Claude Code session. With the prompt empty, `←` detaches and brings back the table.

**5. Leave.** Press `Esc` to return to your shell. One exception applies: if you reached agent view by backgrounding a session with `←`, `Esc` takes you back to that conversation.